**Questions and answers: compatibility in the MCP tasks proposal SEP-1686**

*What does SEP-1686 cover, and is it current?*
It is the Model Context Protocol (MCP) Standards Track proposal, created 2025-10-20, that defined the task primitive and task ID for call-now, fetch-later requests such as tool calls. It survives as a historical record of the experimental tasks feature shipped in the `2025-11-25` specification. In the draft specification, tasks leave the core protocol for the `io.modelcontextprotocol/tasks` extension (SEP-2663). Authoritative requirements live in the current specification.

*Did the proposal break existing clients or servers?*
It stated that it had no backward incompatibilities. Requests behave the same with or without task metadata, and a server unaware of tasks handles them normally.

*Did it require a handshake?*
No. The proposal called for neither protocol version negotiation nor capability declarations.

*How did a client learn that a server had accepted a task?*
A task-supporting server sends `notifications/tasks/created`, which signals that polling for results can begin. When the server lacks task support, that notification is never sent and the client relies on the response to its original request.

*How could one client handle both kinds of server?*
It runs a race. One path waits for the original response, while the other waits for `notifications/tasks/created` and then polls. The client takes the result from whichever completes first. Against a server without tasks, the original response is the one used. The race is what allowed graceful degradation without detecting versions or negotiating capabilities.